Reviewing a multi-agent codebase, Daniel assumes each specialist can call only the tools listed for it. A colleague asks whether anyone has verified that in the code that executes the calls.

The audit behind the support-desk example in Anthropic's single-agent-loop-kit repository, dated 2026-10-08, found a flaw in exactly that place. In the sample app's subagent tool dispatch, `subagents._run_tools` passed any tool name to the backend, not just the agent's declared tools.

The plan marked the flaw as pre-existing and listed it among the open questions for owners. It gave two ways out. The flaw would go away as the remaining subagents fold, that is, as their work moves into the main agent, or it could be fixed on its own. Daniel can read his own dispatch function to see whether it limits calls to declared tools.